**Call logs and recordings across Zoom Phone sub accounts: which classic scope?**

`phone:master`, described as viewing and managing all sub accounts' Zoom Phone information. The Zoom plugin for Claude, in the anthropics/knowledge-work-plugins repository, associates it in its classic scopes reference with a set of call history APIs. On the log side these include "List call logs", "Get account's call logs", "Get call log details", "Sync user's call logs" and "Delete a user's call log". "Get call QoS" is covered as well. For recordings, the list has "Get call recordings", "Get user's recordings" and "Download a phone recording transcript". Voicemail state can be changed with "Update Voicemail Read Status".